Seventy-column Excel spreadsheets, paper forms, sticky notes and legacy government systems 20 years old are examples of the outdated tools that frustrate child welfare staff and worsen social worker turnover. Meanwhile, social workers are in short supply nationwide, and administrative tasks often consume half or more of their time. This account of the problem comes from Anthropic's customer case study on Binti, the child welfare technology company that integrated Claude into its platform.